**Self-hosted session idle right after pickup, no error. Bug?**

*Managed Agents, self-hosted environment, memory store attached. Worker claims the job, session goes `idle`, zero error events.*

That pattern matches a memory store mount failure. The worker, meaning the Python, TypeScript or Go `EnvironmentWorker` process that claims work items from Anthropic's queue and runs tools, mounts the session's memory stores at claim time. If it can't mount one, it fails the work item. The session emits no error event for this and sits `idle` with the `requires_action` stop reason. The silence is expected behavior in Claude Managed Agents, because mount failures are only logged. Check the stop reason, then read the worker's log for the actual cause.